"Desktop internal meeting client" is the first of four high-level scenarios in the Meeting SDK Electron skill of the Zoom plugin, a partner-built Claude plugin in Anthropic's `knowledge-work-plugins` repository. The flow has four parts. A user signs in to the developer's own app. The backend then mints the SDK JWT (JSON Web Token). The Electron app embeds join and start for scheduled meetings, and controllers handle mute, video, chat and share.